**Design note: why Agent Skills load in stages**

*Problem.* Giving Claude deep expertise in many domains takes a lot of material. Loading all of it at the start of every conversation would spend context on content that the current request may never need.

*Foundation.* Agent Skills are modular capabilities, each packaging instructions, metadata and optional resources like scripts or templates. They build on the virtual machine Claude operates in, which has filesystem access. A Skill can therefore be a directory of instructions, executable code and reference materials, arranged like an onboarding guide written for a new team member. This environment lets Skills do things beyond the reach of prompts alone.

*Mechanism.* Because the material sits in files, Claude can read it in stages as the need arises. This is called progressive disclosure. A Skill may contain three types of content, each with its own loading time.

*The always-loaded layer.* Level 1 is the metadata in the YAML frontmatter, written between `---` lines:

```yaml
---
name: pdf-processing
description: Extract text and tables from PDF files, fill forms, merge documents. Use when working with PDF files or when the user mentions PDFs, forms, or document extraction.
---
```

At startup, Claude loads these two fields and includes them in the system prompt. They provide the discovery information for the Skill.

*Consequence.* An untriggered Skill takes up context only for its name and description. A developer can install many Skills without a context penalty.